After copying the files over, a platform engineer named Tomás notices that the documentation keeps mentioning a policy file and an incident log that aren't in his repository. He wonders whether he missed something or has to write them by hand.

He missed nothing. In Anthropic's On-Call Kit (anthropics/oncall-kit), setup generates the remaining files: `STACK.md`, `ONCALL.md`, `lessons.md`, `paging-log.md` and `alert-coverage.md` at the repository root, plus `eval/replay-results.md`.

Three of them carry the roles he was reading about. `STACK.md` is the capability-to-connector map, tying a kind of tool such as the log store to the one his channel has connected. `ONCALL.md` is the standing policy, holding paging criteria, routing and severity. `lessons.md` is the living incident log, which Claude appends to and humans prune.